**Self-check quiz: finishing a migration to Claude Models on Google Cloud (Anthropic managed)**

A team is moving its services from Claude Models on Google Cloud (Google managed) to the Anthropic managed offering, in which Anthropic runs the Claude API behind a Google Cloud project. Answer each question before reading on.

**1. A Ruby app creates `Anthropic::VertexClient` and a PHP app creates `Anthropic\Vertex\Client`. What replaces them?**
Ruby uses `Anthropic::GoogleCloudClient`, and PHP uses `Anthropic\GoogleCloud\Client`.

**2. Which of these names belong to the Anthropic managed offering: `VertexBackend`, `googlecloud.NewClient()`, `vertex::ClientBuilder`, `AnthropicGoogleCloudClient`?**
The second and fourth. Go's `googlecloud.NewClient()` replaces `vertex.WithGoogleAuth()`, and C#'s `AnthropicGoogleCloudClient` replaces `AnthropicVertexClient`. The others are old names: Java's `VertexBackend` gives way to `GoogleCloudBackend`, and Rust's `vertex::ClientBuilder` to `google_cloud::Client`.

**3. A shell script calls the API with cURL. Is a new URL enough?**
No. The headers and the body change as well.

**4. Which header do successful responses from the Anthropic managed offering carry to identify a request?**
The `request-id` header.

**5. The team wants Cloud Audit Logs, Google Cloud's record of API activity, to keep a record of requests. What must it do?**
Turn on Data Access logs for `claude.googleapis.com` in the project's audit log settings, because they start off disabled.

**6. Can the team enable just one Data Access log type?**
It should select all of them. Different routes use different types, so a partial selection can leave some routes out of the record.